**Q: So our growth thread has been going back and forth all afternoon about why signups dropped twice last quarter, and nobody has posted real numbers. Can Claude Tag help settle it?**

A debate that a number would settle is a good fit for an on-demand chart from Claude Tag. Ask in the Slack channel where the metrics get discussed:

```text
@Claude show signup growth by week for the last quarter, and explain the two dips people were debating above.
```

Claude queries your data warehouse, posts progress in the thread, and returns a chart with a short answer there. The prompt names the metric, the weekly breakdown and the time range, and it points to the discussion above. The channel needs a data warehouse connection, such as BigQuery or Snowflake, for the query to run.